# Release checklist: shipping a heavy plugin through the Plugins API

Use this list when a plugin for a Claude Enterprise organization bundles many reference files or a packaged MCP server. It applies both to creating a plugin and to creating a version.

**Choose the delivery form**

- [ ] The request carries one archive, or it carries individual files.
- [ ] An archive is in ZIP format and is named something like `research-kit.zip` or `research-kit.plugin`. One enclosing top-level folder is fine.

**Inspect how the archive was built**

- [ ] The zip tool used DEFLATE or STORE, with no password or other encryption.
- [ ] Symbolic links are absent.
- [ ] No bundled file ends in `.zip`. A dataset shipped as `samples.zip` has to be unpacked or dropped, whereas `server.mcpb` or `server.dxt` can stay.

**Measure it**

- [ ] The request body is within 200 MB.
- [ ] The files total no more than 200 MB once uncompressed. A 90 MB archive that expands to 260 MB passes the first check and fails this one.
- [ ] There are at most 5,000 files.
- [ ] The destination marketplace stays within 1,000 plugins. The count includes plugins that the API does not list, so your inventory may understate it.

Anthropic can raise the 5,000-file and 1,000-plugin limits.

**Prepare for a refusal**

- [ ] The pipeline treats `413` with error type `request_too_large` as an oversized body.
- [ ] For other broken rules, it expects `400` with no `error_code` and logs the `message`, which may be an incomplete list of problems.
- [ ] It assumes that a refused upload stored no plugin or version.
- [ ] It handles refusals even when every box is ticked, because the server applies additional checks.